**I'm dropping an Excel table into a pitch slide. Does Anthropic's Pitch Agent have rules for that?**

Yes. The formatting standards reference of the pitch-deck skill in the Pitch Agent plugin, part of Anthropic's anthropics/financial-services GitHub repository, gives four rules for pasting Excel tables into PowerPoint. First, paste only the formatted table and leave out any source data or calculations. Second, resize the table so it occupies the full section set aside for it. Third, check the column widths and adjust them so no text is truncated. Fourth, confirm that the formatting survived the paste, because colors, borders and fonts may need adjustment afterward.